`name_prefix` is an optional string query parameter of List Compliance Groups, the Claude API endpoint at `GET /v1/compliance/groups`. It filters the returned groups by name prefix, meaning the characters that a group's name begins with. Its default value is the empty string (`""`). The request below passes the prefix `Engineering`:

```bash
curl "https://api.anthropic.com/v1/compliance/groups?name_prefix=Engineering" \
    -H 'anthropic-version: 2026-10-21' \
    -H "Authorization: Bearer $ANTHROPIC_COMPLIANCE_API_KEY"
```